`getting-started` is one of two skills in OpenAI Ads by Markifact, a Claude marketplace plugin for ads in ChatGPT. The skill teaches how to use the Markifact plugin to discover and run marketing operations, how to select connections and accounts, and how to work with files. Its description says it is for onboarding or for guidance on the plugin's workflow.